`networking.type` on a Claude Managed Agents environment-variable vault credential takes one of two values, which decide the outbound hosts the secret can be substituted for.

```json
{ "type": "limited", "allowed_hosts": ["api.notion.com"] }
```

```json
{ "type": "unrestricted" }
```

`limited` comes with an `allowed_hosts` list and is strongly recommended, since it prevents the key from ever being sent to an unauthorized host. `unrestricted` is the fallback for cases where the domains cannot be enumerated in advance.